Six separate tools let Claude list audiences on one streaming TV ad platform, with each audience type named in its tool. CRM audiences use `list_crm_audiences`, company lists use `list_company_list_audiences`, and firmographic audiences use `list_firmographic_audiences`. Lookalikes have `list_lookalike_audiences`, URL matching has `list_url_matching_audiences`, and public audiences have `list_public_audiences`. The platform providing them is Vibe.co, through its connection on the Claude marketplace.